**Revoke** is the action on a certificate's row that retires a CA certificate from an MCP tunnel in the Claude Console. It is the last move in a rotation without downtime, which works because a tunnel can hold up to two active certificates. First register the new certificate next to the old one, then redeploy the proxy with the new key pair and confirm that traffic flows. After you revoke the old certificate, its row remains listed with a **Revoked** badge. MCP tunnels on Claude Platform are in research preview.